`version_id` identifies one revision of an artifact in the Claude Compliance API. An artifact is a versioned document that the assistant generates or updates, and it can be revised across multiple assistant turns in the same chat. Each revision gets a new `version_id`, while the artifact's `id` stays the same. Both fields appear on entries of the `artifacts` array that Get chat messages returns for Claude Enterprise chats.